**Q: Is schema-enforced JSON only for the big flagship models? I'd like to run extraction on Haiku.**

Haiku works. Structured outputs in the Claude API (JSON outputs through `output_config.format`, and strict tool use through `strict: true`) are supported on Claude Haiku 5.5 and Claude Haiku 4.5. The full list:

| Family | Versions |
|---|---|
| Claude Fable | 5, 5.1, 5.2 |
| Claude Mythos | 5, 5.1, 5.2 |
| Claude Opus | 5.6, 5.5, 5, 4.8; also the earlier 4.7, 4.6, 4.5 |
| Claude Sonnet | 5.6, 5.5, 5; also the earlier 4.6 |
| Claude Haiku | 5.5, 4.5 |

One exception affects the first two rows: in a CMEK organization, structured outputs are not available for Claude Fable or Claude Mythos models.